Mining the most diamonds in 45 minutes was the challenge in the title of one Anthropic-led workshop scheduled in London on 20 May 2026, "Agent Battle: Mine the most diamonds in 45 minutes," at 15:00 BST. Earlier that day the schedule had "How we Claude Code" at 10:00, "Ship your first Managed Agent" at 11:00 and "Agents that remember" at 12:00. All were workshops at Code with Claude London: Extended.